**What the TRES Finance Balance Trends report is used for**

Balance Trends, a TRES Finance report comparing the current snapshot with the previous data collection cycle, has four use cases in the catalog of tres-report-advisor, a skill of the TRES Finance plugin for Claude Code. The first is anomaly detection, meaning spotting unexpected changes. The second is daily monitoring. Price impact analysis comes third and isolates price movement from quantity movement. The fourth is board reporting, where the comparison is already built into the report.